**I'm new to this. Could someone show me a working command line call to fetch a connector request?**

Here is a curl call to the Get Connector Request endpoint of the Claude API:

```bash
curl https://api.anthropic.com/v1/organizations/connector_requests/$DIRECTORY_CONNECTOR_ID \
    -H 'anthropic-version: 2026-10-21' \
    -H 'anthropic-beta: ce-connectors-2026-09-16' \
    -H "Authorization: Bearer $ANTHROPIC_API_KEY"
```

Set `DIRECTORY_CONNECTOR_ID` to the connector's directory listing ID, which starts with `mcpd_`. Set `ANTHROPIC_API_KEY` to an Admin API key with `read:connectors` or `read:org_audit`, or a Compliance Access Key with `read:compliance_org_data` while the Compliance API is enabled. Keep the beta header, since omitting it yields `404`. The Connectors API is in beta for Claude Enterprise organizations only.